Marek maintains a spreadsheet of the Claude API keys that his engineering consultancy uses. Each time he switches a paused key back on, he retypes its name and dates by hand, and he would like his tool to fill in the row instead.

The Enable API Key endpoint, `POST /v1/organizations/api_keys/{api_key_id}/enable` in the Claude API's beta organization API, supplies those details itself. It returns a `BetaAPIKey` object describing the key. The documented 200 response contains `id`, `created_at`, `created_by`, `expires_at`, `key_type`, `name`, `partial_key_hint`, `principal`, `scope`, `status` and `type`. In it, `status` is `"active"` and `type` is `"api_key"`.

Marek's tool can parse that JSON and copy `name`, `created_at` and `expires_at` into the sheet. The call applies to disabled keys; it does not restore archived or expired ones, and disabled Admin API keys are re-enabled only in the Console.